A biochemist who runs expression and binding assays has been promised a shortlist of computed designs. Before committing bench time, he wants to know whether the screen was tested against known cases and what was left unexamined.

Binder Gauntlet, a Claude Code skill from Anthropic's `anthropics/life-sciences` repository, produces a validation dossier alongside its design panel. The dossier has four parts. It shows the same screen run on known binders and non-binders of the target. It gives a developability profile of every design, shown against reference proteins. It records the candidates that were set aside and why. It also lists what was not checked. According to the guide, every number can be traced to the program that produced it, and the shortlist can then go to the people who will express and assay it. The quickstart names `dossier.md` among the files to review.